Mike Krieger, Anthropic's Chief Product Officer at the time of the Alexa+ announcement, led a team that helped Amazon's Alexa+ get the full benefits of Claude's capabilities. Anthropic reported his role when it announced that Claude models are helping power Alexa+. It also said that teams from Amazon and Anthropic had worked closely throughout the preceding year.